**Storing an image once and getting an ID for it**

An image that is large, or that appears in many requests to Claude, can be uploaded a single time and then referred to by a short string. That string is a file ID, and the Files API returns it after storing the file. With a Python API client named `client`, open the image in `"rb"` mode and pass it to `client.files.upload`:

```python
with open("vision-example.jpg", "rb") as f:
    uploaded = client.files.upload(
        file=("vision-example.jpg", f, "image/jpeg"),
    )

file_id = uploaded.id
```